CodeRabbit, a code review plugin for Claude Code, performs what its marketplace listing calls context-aware analysis. Two techniques are named for this. The first is AST parsing, where AST stands for abstract syntax tree, a tree representation of a program's structure. The second is the use of codegraph relationships, meaning connections between parts of the code. Both feed into the AI-powered reviews that the plugin produces in Claude Code.